**Code review question: a colleague raised effort to `xhigh` for our Claude Opus 5 agent and touched nothing else. Should another parameter change along with it?**

Check `max_tokens`, the request's output token limit. At `xhigh` or `max` effort, Claude Opus 5 needs that limit to be large, so that it has room to think and to act across subagents and tool calls. Effort (`output_config.effort` in the Messages API) affects every output token, including thinking and tool call arguments, and higher levels spend more of them.

A reasonable first value is 64k tokens. Treat it as a starting point and tune it against your agent's real runs. If you also run Claude Opus 4.8 at `xhigh` or `max`, give it the same treatment: a large `max_tokens`, beginning at 64k.